In Claude Managed Agents, `idle` describes a session that is waiting for your next message or for a tool confirmation. Runtime, billed at $0.08 USD per session-hour, accrues only in `running` status, so such a wait is normally free of runtime charges. There is one exception to plan for. A session with async tools stays `running` for as long as other work continues, even when one tool call is waiting for your answer, and that time is billable.